**Do the example conversations in Anthropic's Claude support chatbot have to be JSON objects, one variable each? That's how I set mine up.**

Anthropic's Python insurance example uses neither JSON nor separate variables. All five sample exchanges are plain text inside a single `EXAMPLES` string. Numbered tags, such as `<example 1>` and `</example 1>`, surround each exchange. `H:` introduces the customer's message and `A:` introduces the assistant's reply. Here is the string trimmed to its second exchange:

```python
EXAMPLES = """
Here are a few examples of how you can interact with customers:

<example 2>
H: Hi, what are your business hours?

A: Our business hours are Monday to Friday, 9 AM to 5 PM EST.
If you have any questions or need assistance, feel free to reach out during those times.
How else can I assist you today?
</example 2>
"""
```